**Custom fields and account checks from Claude**

Custom fields on contacts are addressed by a pair of tools, `list_contact_custom_fields` in the plural and `get_contact_custom_field` in the singular. A tool named `is_phone_only_contacts_enabled` refers to whether phone-only contacts are enabled, and one named `get_profile` refers to a profile. Claude gains these four tools through the ActiveCampaign connector in the Claude marketplace.